**Does routing every uploaded file through code execution save money on the Claude API?**

*I assumed the sandbox was always cheaper than putting files in context.*

Only when there's work for it to do. For tables and PDFs, the Files API plus code execution is the right lever when something has to be extracted or computed, such as totaling a column or pulling particular values from a long report. When there is nothing to extract or compute, skip that route, because the sandbox then only adds tokens. Images have a different fix: downscale them to what the task actually needs before sending them. Sort your uploads by type and task, then apply downscaling to the images and Files API plus code execution to the tables and PDFs that need processing.